**x64, Release and the SDK DLLs: compiling Zoom's Windows samples**

Platform x64 and configuration Release are the two settings to choose once a sample's `.sln` solution file is open. With both in place, pressing Ctrl+Shift+B builds the solution. One task remains after that, since the SDK DLLs still have to be copied into the output directory. This sequence of open, set platform, set configuration, build and copy is the procedure that the samples reference in the Zoom plugin for Claude gives for building the Zoom Video SDK Windows samples.